**"Read the sales file, post to Slack, open a PR": is the config ready?**

This Claude Managed Agents job names a file, so the file must be mounted. Posting calls for the Slack MCP server, and opening a PR calls for the GitHub MCP server in addition to a `github_repository` mount. Both servers and the mount need credentials, and their hosts must be reachable under the environment's networking. Finally, someone must be able to check that the work is done. Walking the description this way, one clause at a time, is the viability check that precedes a run.